**Should I give Claude both the encoded image and its link, to be safe?** *A teammate says the Messages API wants the pair, because the sample he copied had both.*

Send just one. The `base64` and `url` source types are alternatives, and either delivers the image to the Claude Messages API on its own. Anthropic's vision example shows both by making two separate requests with the same picture, the first as `base64` and the second as a `url`. Your application needs only one of those requests.

```python
# Option 1: image_data is the base64-encoded image
source = {"type": "base64", "media_type": "image/jpeg", "data": image_data}

# Option 2: the image's address
source = {"type": "url", "url": "https://platform.claude.com/docs/images/vision-example.jpg"}
```

Choose the line that suits your code, use it as the image block's `source`, and delete the other.